# Quick entry in Claude Desktop on Mac: an overview

Quick entry is a feature of Claude Desktop, Anthropic's desktop app, on the Mac. It puts Claude within reach of whatever application is in front of you. Without leaving the task at hand, you can begin a chat, take a screenshot, share the window of another app, or speak a message using voice dictation.

Every Claude user on macOS can use it. That includes people on the Free plan as well as subscribers to Pro, Max, Ultra, Team and Enterprise. Windows users can run Claude Desktop, but quick entry is currently limited to macOS.

Three system conditions apply. The Mac needs macOS 12 or later for quick entry in general. Voice dictation has a higher floor, macOS 14 or later, so a Mac on macOS 12 or 13 meets the requirement for quick entry but not for dictation. Claude Desktop must also be installed and running, although it can sit in the background with no window showing.

The feature is meant for moments when you want Claude's help but switching apps would break your concentration. Typical uses fall into four groups:

- **Code review and debugging.** A developer shares an error message or an application window with Claude.
- **Quick answers.** A question gets asked without switching away from the current task.
- **Research and writing.** Someone browsing the web captures a screenshot and asks Claude about it in context.
- **Brainstorming.** Voice dictation lets a person talk through ideas hands-free while thinking or moving around.